An engineer at a company selling software to gyms is watching his Convex app grow. Member lists are getting long, more gyms are signing up as separate customers, and he wants advice on designing for that growth.

In Claude, the Convex connector's `get_convex_scaling_guidance` tool provides scaling guidance on six topics: indexes, pagination, realtime queries, workflows, storage and multi-tenant architecture. Pagination, meaning loading results a page at a time, bears on his long member lists. Multi-tenant architecture, meaning one application serving many separate customers, bears on the growing number of gyms. The tool returns guidance and reference material only. The connector's tools do not inspect customer databases, so the advice does not come from examining his data, and he applies it to the app himself.